**Q: Doesn't `/ip-legal:matter-workspace none` archive the current matter?**

No. Archiving is the job of `close`. In the ip-legal plugin of Anthropic's claude-for-legal repository, `none` detaches you from any active matter so that you work at practice level only:

```
/ip-legal:matter-workspace none
```

Its effect is an edit to one line in the practice-level CLAUDE.md, the file that holds the plugin's practice profile. The `Active matter:` line is set to `none — practice-level context only`, and the skill confirms this with you. To return to a matter afterwards, run `/ip-legal:matter-workspace switch <slug>`, which points the same line at that matter's slug.